**Q: I'd like to run Claude Managed Agents sessions on my own machines but restrict what the agent's tools can touch. Does Anthropic have an example of that?**

Yes. The anthropics/claude-quickstarts repository has a demo in `managed-agents/self-hosted-sandboxes/openshell`. It runs Claude Managed Agents sessions on hardware you control and gives every session its own NVIDIA OpenShell sandbox. OpenShell is an open source runtime for agents that enforces file and network rules. You write those rules yourself in a file named `policy.yaml`, and each session's tools are confined by that policy. The arrangement is one policy-governed sandbox per session, so the tool calls of each session execute inside a sandbox created for it.